**Q: Every Claude API IP allowlist error puts some extra data in `details` beyond the code, so I can always parse more fields out of it. Correct?**

Not always. In the Claude API's beta IP Allowlist reference, four details objects contain only the `error_code` field:

- `BetaIPAllowlistBusyErrorDetails`, for `ip_allowlist_busy`
- `BetaIPAllowlistCannotRemoveLastRangeErrorDetails`, for `ip_allowlist_cannot_remove_last_range`
- `BetaIPAllowlistChangesDisabledErrorDetails`, for `ip_allowlist_changes_disabled`
- `BetaIPAllowlistVersionMismatchErrorDetails`, for `ip_allowlist_version_mismatch`

For these four errors, `details` offers the code and nothing else to parse. Other errors do add fields. For example, `ip_allowlist_would_lock_out` includes `current_ip`, the address the request came from, and `ip_allowlist_too_many_ranges` includes `max_ranges`, the most ranges the list can hold.